`skills/list` is the method in the Model Context Protocol (MCP) Skills Extension that enumerates the skills a server serves, where each skill is a directory of workflow instructions with a `SKILL.md`. Every server declaring the extension implements it. The result is not always complete: SEP-2640 (created 2026-04-23, Final status) says that a server whose skill catalog is large, generated, or otherwise unenumerable MAY return an empty or partial listing.